An authorization server whose source-IP allowlist shuts out Anthropic needs special handling in a Claude Enterprise MCP tunnel, and so does one that is located inside your network. In both cases, OAuth sign-in through the tunnel calls for giving that server its own route, meaning a named internal URL in the tunnel's configuration. Apart from this case, create routes only for MCP servers that require OAuth.